**The no-connection time limit on Claude Desktop SSH hosts**

The no-connection time limit stops Claude Desktop's remote server on an SSH host, along with the Claude Code engines under it, when Claude Desktop stays away too long. On Linux and macOS hosts the limit is 30 days with no connection. On a Linux host, an administrator can set a shorter limit that applies to every SSH user. The shorter limit requires Claude Desktop 6.6395.0 or later on each device that connects.